**OK, my client can see that an MCP server has a `code_review` prompt. How do I actually fetch it and pass in the user's code?**

Use `prompts/get`, the Model Context Protocol (MCP) request for retrieving a specific prompt. Its `params` contain the prompt's `name` and an `arguments` object holding the values that customize the template:

```json
{
  "jsonrpc": "2.0",
  "id": 2,
  "method": "prompts/get",
  "params": {
    "name": "code_review",
    "arguments": {
      "code": "def hello():\n    print('world')"
    }
  }
}
```

In this request, the user's code is the value of the `code` argument. Prompt arguments may be auto-completed through the MCP completion API. The example leaves out `_meta` for brevity, and in MCP specification version 2026-07-28 every request MUST include the required `_meta` fields.